**Review comments on a draft slide about MCP**

A colleague drafted three statements for an internal talk on the Model Context Protocol (MCP), the open-source standard for connecting AI applications to external systems. The reviewer's comments follow each one.

> "MCP works only with Claude."

Please correct this. MCP is an open protocol, and a wide range of clients and servers support it. Among AI assistants, ChatGPT supports it as well as Claude. Among development tools, Visual Studio Code, Cursor and MCPJam support it, and there are many others. The slide should carry the practical consequence, which is that this broad support makes it easy to build once and integrate everywhere.

> "MCP is only for looking things up."

This understates it. Two examples show AI applications producing something. Starting from a Figma design, Claude Code can generate an entire web app when MCP connects the two. AI models can also use MCP to create 3D designs on Blender and then print them out using a 3D printer.

> "An enterprise chatbot that uses MCP is limited to a single database."

Remove the limit. MCP can enable an enterprise chatbot to connect to multiple databases across an organization. Users of that chatbot can then analyze data through chat.

Suggested replacement text: "MCP is an open protocol that many assistants and development tools support. It can enable web apps generated from Figma designs, 3D designs made on Blender and printed, and chat-based analysis across an organization's databases."